New to-do items go under the Active heading of `TASKS.md`, each one written as `- [ ] **Task**` with an empty checkbox and a bold title. Details such as a due date or the person the work is for are added when the user supplies them. Claude is directed to do this after a user says "remind me to" or "add a task", according to the task-management skill of Anthropic's productivity plugin.